# Design note: adding a self-hosted Agent Proxy to Claude Code runners

**Context.** Claude Code self-hosted environments execute cloud sessions on runners, which are programs on hosts inside your network. The feature is in public beta on Team and Enterprise plans and is off by default. The self-hosted Agent Proxy is a proxy you run in that network to add saved credentials to sessions' requests. It is also in public beta and needs Claude Tag.

**Routing.** Once a runner is pointed at the Agent Proxy, it registers and polls through the proxy by default. Claude Code on that runner sends each session's requests to the proxy, and requests bound for `api.anthropic.com` are no exception. The proxy checks requests with Anthropic, forwards API calls to Anthropic, and passes allowed requests on to the hosts that sessions call. The optional orchestrator, which starts runners, polls Anthropic directly.

**Enforcement.** Pointing a runner at the proxy does not confine its sessions. Each runner needs the runner egress rule, which is the only thing that stops a session from reaching other hosts directly.

**GitHub traffic.** A session that uses Anthropic-managed git ordinarily carries github.com traffic over a WebSocket that its child Claude Code process opens. Behind the Agent Proxy, the proxy relays that traffic to Anthropic in place of the WebSocket.

**What Anthropic receives.** In addition to the conversation, Anthropic gets the proxy's checks and the relayed GitHub traffic. That material can contain secrets that sessions send, for example cookies, API keys in headers, and tokens in query strings.